At noon, an organization Owner at a design agency changed the default model for everyone and deleted an outdated environment variable. Hours later, developers with open Claude Code sessions still see the old values, and she wonders whether the change was saved.

She edited server-managed settings, the configuration that Claude Code on Teams and Enterprise plans fetches at startup and polls for hourly during active sessions. Claude Code applies most updates to running sessions without a restart, but some apply only at the next launch. These include:

- OpenTelemetry exporter configuration
- The `model` key
- The removal of a variable from the `env` block

Both of her edits are on that list, so the behavior is expected. Developers get the new `model` value and lose the deleted variable when they next launch Claude Code.